**Test connection crashes my group lookup, and so do a lot of Claude Tag requests. What do they have in common?**

Their `actor.id` is null. Inference hooks (Claude Enterprise only) attribute each request to an `actor`, and on every request where `actor.id` is null, `actor.groups` is null or absent too. A connection test is one such request, and many requests from Claude Tag are others.

A non-null ID doesn't guarantee a list either. `actor.groups` is also null or absent when Anthropic can't look up the user's groups. In all of these cases the groups are unknown, which differs from an empty list meaning the user is in no groups. Give your AI security server a default policy for unknown groups, so that it still returns an allow or deny verdict.